A consultant asked Claude for a review of ads from four competitors. Three are already in the library, the fourth could not be matched from its Facebook link, and she says she has no time to dig up the page's number herself.

The QuickDesign skill covers this case when a brand is being added to Spy Brands, QuickDesign's competitor ad library. Asking the user for the numeric Facebook page ID is the last of its resolution strategies for `quickdesign spy add`. If the user doesn't know how to look up the ID or doesn't want to, Claude falls back to "skip" and does not loop.

In practice, Claude tells the consultant that the fourth brand can't be added in this turn. It then continues with the parts of the original task that don't depend on that brand, which here means reviewing the three competitors that are already indexed.